`system.message` is the Claude Managed Agents (beta) event for appending privileged system-level context to a session. The added context applies to the turn it accompanies and to every turn after that one. Support depends on the model, since only some models accept the event. If the primary model is not among them, the API rejects the event and returns `model_does_not_support_mid_conversation_system`.